**Following a retry counter through six requests**

An agent written with the Anthropic Python SDK streams tool calls by hand, with `eager_input_streaming` enabled on its tools. Its `try` block wraps `client.messages.stream(...)`, sets `json_retries = 0` once `get_final_message()` succeeds, and ends with this handler:

```python
except ValueError:
    json_retries += 1
    if json_retries > 2:
        raise
    continue
```

| Request | Outcome | `json_retries` afterwards |
|---|---|---|
| 1 | `ValueError` while iterating | 1 |
| 2 | Final message received | 0 |
| 3 | Final message, two calls, one with wrong types | 0 |
| 4 | `ValueError` | 1 |
| 5 | `ValueError` | 2 |
| 6 | `ValueError` | 3, exception re-raised |

Request 2 is an exact repeat of request 1. The SDK raises on wholly unparseable tool JSON before the `tool_use` block is complete, which leaves no `tool_use_id` for an error `tool_result`. Re-sending with `messages` unchanged is the available move.

The reset after request 2 explains why the run survives until request 6. Only consecutive failures of one turn count toward the cap.

Request 3 never touches the handler. Its bad input parsed, so the block has an `id` and is answered without running the tool:

```python
{"type": "tool_result", "tool_use_id": block.id, "is_error": True,
 "content": json.dumps({"INVALID_JSON": json.dumps(args)})}
```

Here `args` is `block.input`. The loop moves on to the turn's other call, then appends `response.content` as the assistant turn and one user message holding both results. A path that escapes the project root would be rejected block by block in the same manner.

An API error on any request would bypass this table altogether. API errors are not `ValueError`, so they propagate past the handler.